Even with no encryption key set up, some people in a Claude Platform organization usually get mail from Anthropic when a bucket used as customer-owned storage fails or recovers. Mail also usually goes out when a customer-managed encryption key fails or starts working again. These messages run alongside the events from organization webhooks (beta, Claude API). The recipients are members who can manage encryption keys; for bucket emails, that means a role such as `admin`.